**`BetaRunnableTool.of` and objects captured from your application**

`BetaRunnableTool.of` takes an input class and a lambda, and that lambda can use objects created elsewhere in your application. In the Claude Java SDK's tool runner (beta), the helper that executes tools Claude calls, this lets a tool delegate to an existing instance. Here `WeatherService` stands in for a class the application already has, and `GetWeather` is an input class with public `location` and `unit` fields.

```java
WeatherService weatherService = new WeatherService();

BetaRunnableTool getWeather = BetaRunnableTool.of(
    GetWeather.class,
    input -> BetaToolResultBlockParam.Content.ofString(
        weatherService.currentWeather(input.location, input.unit)));
```